Because generated tests for API methods check nothing beyond shapes against the mock server, hand-written code needs its behavior tests in a hand-written file. Those tests go through the public API with HTTP mocked. When the code shapes a request, they assert on the method, path, headers and body of the wire request. A guard is exercised on both sides, and any behavior change ships with a test that fails without the change and passes with it. The `CLAUDE.md` of the anthropic-sdk-rust repository lays out these testing rules.